Half of the bug fixes proposed by agents at Doctolib were accepted and merged by the team owning the affected product, and every identified bug received such a proposal. Anthropic's case study of the healthcare company also put the agents' share of all Doctolib pull requests at 10%. The agents behind these figures were Doctolib's own remote coding agents, built on Claude Code.